To check that a Claude Code plugin you just installed is working, type `/` in the session and look for entries shaped like `/<plugin>:<skill>`; for the `commit-commands` plugin, `/commit-commands:commit` should appear. Two other places list the plugin. In a session, the **Installed** tab of `/plugin` shows it with its scope. From the shell, the command that reports `Version`, `Scope`, and `Status` is `claude plugin list`.